Client code that watches for idle streams should allow for gaps of roughly 30 seconds between events when a Messages API request includes the advisor tool (beta). While the executor model waits on the advisor model, whose run is not streamed, standard SSE `ping` keepalives arrive at about that interval and nothing else does. Brief consultations may pass with no ping at all. The client can tell when the gap starts: it opens at the `content_block_stop` that closes the `server_tool_use` block named `"advisor"`.